# A planning conversation about what CMEK adds to operations

An engineering lead and a platform engineer were estimating the day-to-day effects of customer-managed encryption keys (CMEK) for their Claude Platform organization.

**Lead:** What does our key actually do?

**Engineer:** It wraps other keys. Anthropic encrypts our stored data with data keys, and our key encrypts those data keys, which is envelope encryption. Whenever Anthropic writes or reads stored data, it asks our key management service, the KMS, to wrap or unwrap a data key.

**Lead:** So our KMS is in the path. Will that slow things down?

**Engineer:** Possibly a little. Each wrap or unwrap is a round trip to the KMS, and that can add a small amount of latency to reading and writing stored data.

**Lead:** Which services can hold the key, and is there a bill?

**Engineer:** AWS KMS, Google Cloud KMS or Azure Key Vault. The provider might charge for the key, so I will ask ours.

**Lead:** I want to notice if someone alters the setup. Where does that show up?

**Engineer:** Changes to the CMEK configuration appear in the Compliance API Activity Feed. The feed does not include key operations, though. For the individual wraps and unwraps we would look at our cloud's audit log, which can record them.